### Webhook events for storage failure and recovery in PHP

Applications that want a webhook event when external storage fails, and another when it recovers, got PHP support for those events on 2026-11-23. Anthropic PHP SDK 1.13.0 added them, together with a new error code for creating Message Batches. The Admin API feature related to these events came in the same release, in beta, under the name External Storage.